**A call has a tool_result already. Isn't it finished?**

Q: Beginner question. To see whether tool work is outstanding when compaction happens, I check that each tool call has a `tool_result`. Is that the right test?

A: It misses async tools. On the Claude API, one async call can collect several `tool_result` blocks over time, so having a result doesn't show that it ended. What counts is the most recent result for that call ahead of the `compaction` block, the block in which threshold compaction (beta) returns its summary. If that result has `status: "running"`, the call was still running at the block.

For example, a call with two results before the block, the later one marked `"running"`, is still open. You then keep the original messages in front of the block so its later results are accepted.